"Will the nightly job break if it isn't allowed to log in to Anthropic?" The question comes from a teammate at a fishing-charter booking site, where Claude uses a boat-availability MCP server on Kubernetes. Only one cluster identity was ever authorized.

Nothing will break. With programmatic access, the Anthropic Helm chart for MCP tunnels on Claude Platform (research preview, access by request) uses two ServiceAccounts, both named from the Helm `fullname`. The setup component's account, `mcp-tunnel-setup` for release `mcp-tunnel`, is the one the Workload Identity Federation rule must cover.

The other account belongs to the CronJob that runs daily and renews the server certificate as needed. That job does not call the Tunnels API. It renews the certificate locally and needs only Kubernetes RBAC, which the chart grants. The team leaves the federation rule as it is.